A systems administrator is writing setup notes for her department and treats "stop asking me for approval" and "keep it away from the rest of the machine" as a single Claude Code setting. A developer reviewing the notes says these are two different controls.

The developer is right. In Claude Code, permission modes decide whether a tool call runs and whether the user is prompted beforehand. Isolation, provided by a sandbox, container, or virtual machine, restricts what a command can access once it is running.

The controls complement each other. When a permission mode lets actions proceed without a prompt, the isolation boundary is what limits their reach. Her notes therefore need two entries: one naming the permission mode, and one naming the isolated environment, such as a dev container for sessions run with `--dangerously-skip-permissions`.